To keep his chat history tidy, a freelance developer named Tomasz strips Claude's replies down to their text before storing them, and he posts each tool's output as a separate message. His requests now get rejected whenever tools are involved.

A Model Context Protocol (MCP) client that loops over Claude's tool calls has two obligations. It replays the assistant message exactly as Claude returned it, thinking blocks included. It also answers every `tool_use` block (a tool request from Claude) in a single user message of `tool_result` blocks. The Messages API rejects a conversation in which the two do not line up.

The TypeScript client in the MCP tutorial "Build an MCP client" (docs version 2026-07-28) collects all results in one `toolResults` array and stores `response.content` unedited:

```typescript
this.messages.push({ role: "assistant", content: response.content });
this.messages.push({ role: "user", content: toolResults });
```